Henrik's team at a retailer reaches Claude through Claude Platform on AWS. He copied a command that attaches an uploaded file to an agent session, but it points at `api.anthropic.com` and uses an API key, while he holds AWS credentials.

The beta Managed Agents endpoint Add Session Resource has an AWS form. The host includes the AWS region, curl signs the request with `--aws-sigv4` and `--user`, and headers carry the session token and workspace ID:

```bash
curl https://aws-external-anthropic.$AWS_REGION.api.aws/v1/sessions/$SESSION_ID/resources \
    -H 'Content-Type: application/json' \
    -H 'anthropic-version: 2026-10-21' \
    -H 'anthropic-beta: managed-agents-2026-04-01' \
    --aws-sigv4 "aws:amz:$AWS_REGION:aws-external-anthropic" \
    --user "$AWS_ACCESS_KEY_ID:$AWS_SECRET_ACCESS_KEY" \
    -H "x-amz-security-token: $AWS_SESSION_TOKEN" \
    -H "anthropic-workspace-id: $ANTHROPIC_AWS_WORKSPACE_ID" \
    -d '{
          "file_id": "file_011CNha8iCJcU1wXNR6q4V8w",
          "type": "file",
          "mount_path": "/uploads/receipt.pdf"
        }'
```

Henrik keeps the version header, the beta header and the JSON body from his copied command, since they are the same as in the `api.anthropic.com` request.